Tomás wrote error handling for an e-learning app that calls Claude from Java. One catch block took the SDK's exception for unexpected HTTP statuses and held the logic for a 413 response. He upgraded, and that block stopped firing.

The Anthropic Java SDK changed how those failures surface. Version 3.5.0 (2026-11-04) added exception classes for HTTP statuses and for API error codes. In that release, statuses 408, 409, 412, 413, 431 and 499 began throwing their own classes instead of `UnexpectedStatusCodeException`.

Any handler that relied on `UnexpectedStatusCodeException` for one of those six statuses has to be revised, and Tomás should catch the dedicated class for each status he handles. Version 3.5.0 also added `errorCode()`, `errorDetails()`, `type()` and `apiMessage()` to `AnthropicServiceException`, which help when one handler has to tell errors apart.